After months of tuning his AI assistant to suit the way he works, an analyst at a hedge fund finds it tiresome to leave it whenever he needs his research provider's original material. He wonders whether that material could come to the tool he already has.

BWG Global Research built its Claude plugin for this purpose. According to BWG's own listing in the Claude Marketplace, the plugin is about "Giving investors direct access to our proprietary primary research through the AI tools they already use and have customized." The claim is BWG's, and the audience it names is investors. The research in question is proprietary to BWG. For the analyst, the practical step is to add the BWG Global Research plugin from its listing with the "Add to Claude" link.